A spreadsheet at a children's book publisher tracks which iPhone and Mac apps call Claude from the device and which workspace pays for each. It is out of date, and the finance team expects to have to open every workspace to rebuild it.

The Claude Console already has the list. These apps authenticate with App Attest, and each is registered as an app integration that belongs to one workspace, the one billed for its usage. The App integrations page at `platform.claude.com/keys/app-integrations` covers every workspace in the organization. Its **Workspace** column shows which workspace each integration belongs to.

To see only the picture-book team's apps, someone selects that team's workspace in the **Workspace** filter, which narrows the list to that one workspace. The same page is where integrations are created with **Create app integration** and permanently revoked from a row's **More actions** menu.